**Q: It's been a while since we marked this customer and the EFS status is stuck on `pending`. Where does their traffic go meanwhile, and what could be wrong?**

`pending` in `programs.efs.status` means Anthropic hasn't yet decided whether to approve the customer's user profile for Enterprise Frontier Safeguards (EFS). For as long as it reads that way, keep the customer's requests out of the workspace that has EFS on, and retrieve the profile again later to see whether the value moved.

Anthropic usually decides within seconds, so a status that doesn't budge deserves a look. The fix to check in that case is the one for a mark made under the zero data retention (ZDR) terms.